Priya runs the backend for a small ticketing startup, and her team keeps jumping between an editor, a terminal and the cloud console whenever they ship a function to Amazon's cloud. She wants one place to do the whole job, from sketching an app to fixing it after release.

AWS Serverless, a plugin in the Claude plugin marketplace at claude.com/marketplace/plugins/aws-serverless, is aimed at that workflow. Its listing describes it as a way to design, build, deploy, test and debug serverless applications with AWS Serverless services, working directly from the editor. For Priya, that means the five stages she currently spreads across several windows are all within the plugin's stated scope. Her first step is to open the marketplace page for AWS Serverless, where the plugin can be installed and its source viewed.